**Q: "Tailored recommendations" sounds vague to me. What concrete things would the Claude Code Setup plugin actually suggest?**

The plugin's listing in the Claude marketplace on claude.com gives two examples. For React projects, Claude Code Setup may recommend Playwright MCP, a suggestion in its MCP server category. When it detects authentication code in the codebase, it may recommend security-reviewer subagents. The triggers differ: the first follows from the project being built with React, and the second follows from a kind of code found in the project. Both are offered as examples of suggestions based on your specific tech stack, and the plugin's recommendations also cover skills, hooks and slash commands.